**Self-test: sound or flawed? Four effort sweep plans for the Claude API**

In each plan, a developer compares values of `output_config.effort`, which sets thinking and tool-call depth on Claude models that expose it, by replaying sample requests at several levels. Judge each plan before reading the verdict.

**Plan 1.** Priya shuffles her sample before each level and alternates between `low` and `high` as she goes.

*Flawed.* Prompt cache reads will not be comparable. She should fix one order, complete every request at the first level, and only then begin the second.

**Plan 2.** Marco orders his runs correctly, yet the cache meters for his two levels remain far apart. He flags this in his write-up and leans on output-side cost when he compares the levels.

*Sound.* A material cache difference should be disclosed, and the reading should be weighted toward the output side.

**Plan 3.** Lena's agent has a tool that deletes calendar entries. She has no scratch environment and cannot stub the tool, so she replays the whole sample against production late at night.

*Flawed.* The hour does not matter, since the replay still mutates real state. A stub or a scratch environment is the first choice. Without either, she should sweep only the requests that are safe to replay and state that the sweep was limited.

**Plan 4.** Tomas migrates to a different Claude model and keeps `medium`, because it won his last sweep.

*Flawed.* Models differ in their default effort, and the token allocation behind `medium` may not match what it was on the old model. He needs a fresh sweep that begins at the new model's default.